Watch the bucket, because the 7-day period to respond to a Safety Case begins when Anthropic sends it. Reviewing these cases belongs to your team in a workspace with the beta Enterprise Frontier Safeguards on Claude Models on Google Cloud (Anthropic managed). Anthropic's small, specialized team stops reviewing new prompts and responses once a change made by the Claude Console takes effect. That change, applied when the workspace is saved or created with your bucket, switches off Anthropic Human Review, which this feature always keeps off.